**Planning scenario: an MCP server moves from a public address to the internal network**

Suppose agents on a Kubernetes install of self-hosted Claude Managed Agents use a Model Context Protocol (MCP) server for their tools. That server is about to move behind the company network, with a certificate signed by the company's own certificate authority. The plan depends on two questions.

**Who signed the new certificate?** A private authority did, so the Claude Managed Agents server must receive that authority's certificate, saved as `ca.pem`, ahead of the allowlist change. On Kubernetes, open the server values file and look for `server.trustedCA.configMapName`. When a value is there, add the certificate to the `ca.pem` in that ConfigMap. When none is, set it to `cma-trusted-ca` and run:

```bash
kubectl -n cma-server create configmap cma-trusted-ca --from-file=ca.pem
```

A Docker Compose install would supply the certificate through the file that `SSL_CERT_FILE` names in `.env`.

**Where will the server live, and who holds its DNS records?**

- If the name resolves into `10.0.0.0/8`, `172.16.0.0/12`, or `192.168.0.0/16` and you control the records, allow it by hostname. List it in `mcp.allowed_hostnames` and, without a port, in `mcp.private_hostnames`. Control matters because the records' owner can aim your server at other private addresses.
- If the server sits in another range, or the records belong to someone else, allow it by IP address in `mcp.allowed_hostnames` and use that address in the agent's URL. The MCP server's certificate must include the address. Take this path only if you trust your other allowed MCP servers, because they can redirect requests there.

Once the certificate is in place, allow the host and apply that change.